# Design note: producing a report in Chat without altering the inputs

This note maps the stages of a small reporting job onto the capabilities of Chat in Claude Desktop on third-party (3P). The user attaches a sales file to a conversation inside a project and wants a summary.

**Inputs stay unchanged.** Claude's access to attached files is read-only. Because the conversation is inside a project, Claude can also list and read files in folders added to the project in Claude Desktop, again without changing them.

**Open questions.** If the reporting period is unclear, Claude has the `AskUserQuestion` tool for presenting multiple-choice questions.

**Calculation.** Running code over the data requires advanced file analysis. With it on, Claude can execute code in a local sandbox against the attached file and the files in the project's folders.

**Output.** Three kinds of result are possible.

- *A file.* The conversation's scratch directory is a working directory where Claude can create and edit documents, data files and HTML artifacts, then offer them for download or preview.
- *A drawing.* Claude can draw charts, diagrams and question forms directly in the conversation. The drawing's frame reaches at most a few public library sites, each only when `allowedEgressHosts` allows it. Clicking in a drawing can open a web link.
- *A live artifact, design or slide deck.* Live artifacts are interactive pages. Designs and slide decks are available only where Design and Slides has been turned on.

**Later revisions.** In Claude Desktop 20.3155.0 or later, Claude can list, read and change live artifacts, designs and slide decks that other chats and tasks made on the device, so next month's conversation can update this month's deck.